To get cheaper, quicker answers from a home-brewing recipe assistant, its creator has been trimming prompts by hand and wonders whether the Claude API has a proper dial for this.

The dial is the effort parameter. It tunes Claude's intelligence against token spend, letting a developer give up some capability for faster speed and lower cost. Claude Sonnet 5 has five levels: `low`, `medium`, `high`, `xhigh` and `max`. The assistant's requests never set one, so they have been running at `high`, the default on Claude Sonnet 5 and also the default on Claude Sonnet 4.6.

The creator can experiment with other levels on real brewing questions to tune token usage against answer quality. Moving to `medium` reduces tokens at some cost in intelligence, while `low` is reserved for short, scoped tasks and latency-sensitive work that is not intelligence-sensitive.